**What does `customer_type: "subscription"` mean in Claude Code analytics?**

*I see a `customer_type` field in the Claude Code Analytics API. If I filter on `subscription`, I get everyone who logged in with their claude.ai plan, right?*

That filter won't give you those users. The `customer_type` field holds one of two values, `api` or `subscription`, but neither changes the scope of the data. Whichever value a record has, it describes usage that was authenticated against your Claude Console organization.

People who sign in to Claude Code with a Claude subscription plan, such as Pro, Max, Team, or Enterprise, have their usage attributed to their claude.ai organization, and the Claude Code Analytics API doesn't return it. Read `subscription` as a customer account type on Console-authenticated usage, not as a window into claude.ai sign-ins.